**Need a Claude Code hook that runs my script before git commands, not every shell command. Config?**

Combine two filters in your settings file. A `Bash` matcher on the `PreToolUse` event selects shell calls, and an `if` field on the handler narrows them to commands matching `git *`:

```json
{
  "hooks": {
    "PreToolUse": [
      {
        "matcher": "Bash",
        "hooks": [
          {
            "type": "command",
            "if": "Bash(git *)",
            "command": "\"$CLAUDE_PROJECT_DIR\"/.claude/hooks/check-git-policy.sh"
          }
        ]
      }
    ]
  }
}
```

The `if` value is written in permission rule syntax, and for `Bash` the part in parentheses is matched against the command. Expect the script to run occasionally on other input too: when Claude Code can't split a Bash command into subcommands, it runs the hook without applying the pattern.